**Q: Typical IP problems flagged in a product-legal launch review?**

The Eight-Category Launch Review Framework, the default checklist in Anthropic's Product Counsel plugin (`product-legal`, in anthropics/claude-for-legal), lists three common findings for its IP (intellectual property) category. One is a copyleft license in a new dependency, which matters because some copyleft licenses create obligations inconsistent with a proprietary product. Another is unclear training data provenance, meaning the origin of the training data isn't established. The third is user-generated content without a notice-and-takedown process, and for that finding the framework says to research the applicable safe-harbor regime.